**Q: I only want to control Claude Desktop's updates and proxy from MDM. I thought any managed profile makes the whole configuration window read-only. Is it all or nothing?**

It isn't. A managed source, such as an MDM profile or registry policy, can set only app-behavior keys, which cover things like an update policy, a restart window or a network proxy. The device then keeps the rest of its configuration. The configuration window stays editable, and values from the local configuration, a bootstrap server or the Enterprise Admin Console still apply.

Two caveats hold. Claude Desktop takes certain keys from the profile alone and ignores other sources for them, and even this kind of profile changes some behaviors on the device. Setting any key other than an app-behavior key makes the window read-only.